**Tracing the engineer's values back to their source**

Tokens arriving through the organization's secrets manager, plus an ID beginning with `tnl_` and a domain shaped like `abc123.tunnel.anthropic.com`, are the end of an Owner's work on a Claude Enterprise MCP tunnel. A setup token is included only if the engineer isn't using their own certificates; a connect token always is. All of it starts, after the organization gains access to MCP tunnels, with creating the tunnel under a name that can't be changed later, in claude.ai at **Organization settings > Tunnels**.